Whether C# code sees one page of Claude API models or all of them depends on the loop written after the list call. In both cases the call is awaited first, because the Anthropic C# SDK hands back a task that `await foreach` cannot enumerate directly. A plain `foreach` over `page.Items` stops at the end of the fetched page. The asynchronous loop below continues through the remaining pages. The task in question is the `Task<ModelListPage>` that `client.Models.List()` returns.

```csharp
var page = await client.Models.List();
await foreach (var m in page.Paginate())
{
    Console.WriteLine(m);
}
```